A clinical researcher named Tobias has never typed a prompt into an AI tool, and his days are broken into gaps of a few minutes between study visits. He assumes any training would be aimed at programmers. AI Fluency for Scientists (beta), a Claude Academy course, is written for working scientists in the life sciences, and it counts clinical researchers alongside bench and computational ones. No AI experience is needed to start. Every lesson runs between 2 and 7 minutes, which fits the gaps in Tobias's schedule. He should have Claude open while he works through it, because most of the lessons are hands-on exercises done in Claude.